An implicit conversion keeps thinking configuration short in the Anthropic C# SDK. The concrete variant classes convert to `ThinkingConfigParam?` automatically, so the developer never constructs a wrapper object around them. To request the mode in which Claude Opus 5.6 chooses its own amount of thinking, the code assigns a `ThinkingConfigAdaptive` directly to the `Thinking` property of `MessageCreateParams`.

```csharp
using Anthropic.Models.Messages;

var parameters = new MessageCreateParams
{
    Model = "claude-opus-5-6",
    MaxTokens = 16000,
    Thinking = new ThinkingConfigAdaptive { Display = Display.Summarized },
    Messages = [new UserMessageParam { Content = "Is 391 a prime number?" }],
};
```